**Eight skills in one Claude plugin**

Eight agent skills divide up work with Ultralytics Platform and YOLO models in a single Claude marketplace listing. Datasets go to `yolo-datasets`, model choice to `yolo-models`, training to `yolo-training`, improvement and hyperparameter search to `yolo-tuning`, inference to `yolo-inference`, and export to `yolo-export`. Operating Platform from a terminal, script or app code falls to `platform-cli`, while `yolo` is the general skill. All eight belong to the plugin called Ultralytics YOLO.